Under the Claude API's preserved thinking feature, switching back to an earlier model brings its reasoning back into use. The API never modifies your messages, and dropping a thinking block for one request isn't counted as a change to the conversation, so blocks from both models remain valid. Take the sequence Claude Fable 5.1, Claude Opus 5.5, Claude Fable 5.1: on the final request, Fable 5.1 reads its own earlier blocks plus the one Opus 5.5 wrote. Permanent loss occurs only when your code deletes the blocks.